A penetration tester who audits software built on Model Context Protocol (MCP) SDKs wonders whether anyone in the community is working on how SDK flaws get reported. He is thinking about drafting a process of his own.

The MCP Security Interest Group already has this on its discussion agenda. The topic "SDK vulnerability disclosure" has the status "In progress", and its champions are the group's facilitators, Den Delimarsky and Paul Carleton, both of Anthropic. It is the only one of the five listed topics with that status; the other four are open and have no champion. The tester can bring his ideas to the `#security-ig` channel on the MCP Contributors Discord. The group also serves as a point of contact for reporters who have filed a private security advisory against an MCP repository and need help reaching the right maintainer.